A first-year trainee receives a rambling email from a client who is quarrelling with a supplier, suspects a missed date and wonders whether the agreement was valid at all. The trainee cannot tell which kind of legal work should come first.

The Lawtern plugin for Claude has a skill for this position, called `asystent`. Its listing describes it as the entry point for work with Polish and EU law when a request is general or spans several fields at once. The skill does three things: it identifies the task, it establishes which facts are missing, and it routes to the appropriate Lawtern skill. The plugin's other skills include `spory` for disputes, `terminy` for deadline and interest calculations and `umowy` for contracts. Lawtern's listing notes that answers are informational and do not constitute legal advice.